While upgrading a subtitle-translation service from Claude Opus 5 to Claude Opus 5.5 on the Claude API, an engineer finds a line that adds a dated header to each quick-turnaround request. Nobody remembers whether the new model still needs it.

The header is `fast-mode-2026-02-01`, a beta header for fast mode, the setting that gives up to 2.5x higher output tokens per second at premium pricing. It is required only in Messages API requests to Claude Opus 5, where fast mode is a research preview. Claude Fable 5.2, Claude Mythos 5.2, Claude Opus 5.6 and Claude Opus 5.5 are not listed as needing it.

Any Messages API traffic left on Claude Opus 5 keeps the header. The upgraded Python SDK call needs only `speed`:

```python
client = anthropic.Anthropic()

response = client.messages.create(
    model="claude-opus-5-5",
    max_tokens=4096,
    speed="fast",
    messages=[{"role": "user", "content": "Translate these subtitles to Spanish"}],
)
```